An investigation of today's routing decisions should precede any automation of ticket routing with Claude. Useful questions include: What criteria determine which SLA (service level agreement) or service offering applies to a ticket? Does routing decide which support tier or product specialist receives it? How does the team prioritize tickets? The answers describe how the support team currently handles routing.